# Where you run it matters: Claude Code commands by surface

Claude Code can be used in several ways, including a local terminal, the desktop app, non-interactive mode (`-p`) and the Agent SDK. A few commands carry conditions about where they are run.

**`/plan open` belongs in a local terminal session.** Run there, it opens the plan for the session in the sidebar or in your editor. If the editor is the one used, plan mode is switched on at the same time.

**`/permissions` gives way to settings files in the desktop app.** The command opens a dialog for allow, ask, and deny rules on tool use. That dialog is also the place to look back at recent auto mode denials, and the auto mode classifier rules can be read and changed under its **Auto mode** tab. In the desktop app, you edit your settings files instead.

**`/remote-env` applies to sessions started from the CLI.** It chooses the default cloud environment for cloud sessions that you launch from there.

**`/reload-plugins` is narrower outside the interactive terminal.** The command applies pending plugin changes without a restart. Starting with v2.1.260 it is also available in `-p` mode, the Agent SDK, and the desktop app, but there it responds only to input typed directly into the session and leaves plugin MCP server changes unapplied.

| Command | Surface note |
|---|---|
| `/plan open` | Local terminal session |
| `/permissions` | Desktop app: edit settings files |
| `/remote-env` | Cloud sessions started from the CLI |
| `/reload-plugins` | Limited in `-p`, Agent SDK, desktop app |